Ahead of a 1:1, team lead Rafael wants to see who his rep recently contacted, what those people's jobs are, and whether the sends went through. The drill-down in the Common Room plugin's manager-report skill, a list of individual actions, supplies most of this directly.

Each row gives the date, rep, action type, play, destination, `status`, contact email, domain and `recordId`. Failed sends are included among the rows, so Claude shows the status and Rafael can tell an attempt from a success.

Names and titles are not in the rows. They come from `list_objects`, called with the contact's `id` and these properties:

```
properties: ["fullName","title"]
```

That lookup takes one call per contact, so the skill fetches names and titles only for the rows shown. For Rafael's 1:1 prep, that means five recent actions.